Each scheduled task in Claude Cowork runs as its own session, and its results can be reviewed like those of any other task. There are two places a task can run. In the cloud, it runs on schedule even if the computer is asleep or Claude Desktop is closed, and it works with the person's connectors and the files saved to their Claude account. With the computer, meaning the task uses a folder or has **Require this computer** on, it runs only while the computer is awake and Claude Desktop is open.